**Why don't per-user Claude Tag rows add up to the total?**

*I summed every named user from the cost endpoint and came up short of our Claude Tag total. I was sure those had to reconcile. Is the data broken?*

The gap is expected. When you group the Analytics API's beta cost endpoint (available on Claude Enterprise) by `claude_tag_user_id`, a row with a null value collects spend that has no attributable person. Examples include the channel session's own work, which is `monitoring` spend; work Claude started on its own in a thread started by Claude, another app or a bot, which is `proactive` spend; and a routine whose creator can't be identified. Because that spend belongs to no user, the per-user rows can sum to less than your Claude Tag total.